**Worked example: checking two meeting calls against the Zoom React Native wrapper's required fields**

A developer is building a React Native app on the Zoom Meeting SDK wrapper, whose six methods are `initSDK(config)`, `isInitialized()`, `joinMeeting(config)`, `startMeeting(config)`, `updateMeetingSetting(config)` and `cleanup()`. The app has one screen for joining and one for starting, and the first draft reuses a single config for both:

```ts
const config = { userName, meetingNumber };

await joinMeeting(config);   // join screen
await startMeeting(config);  // start screen
```

Checked against the Wrapper API Reference in the partner-built Zoom plugin for Claude, the join call is complete. `joinMeeting` needs `userName` and `meetingNumber`, and both are present. The developer could extend it with any of the optional fields `password`, `zoomAccessToken`, `vanityID`, `webinarToken`, `joinToken` or `appPrivilegeToken`.

The start call falls short. `startMeeting` needs `userName` and `zoomAccessToken`, and the draft supplies no token. Its `meetingNumber` is allowed there, but only as one of three optional fields, alongside `vanityID` and `inviteContactId`. The corrected version gives each method its own minimal object:

```ts
await joinMeeting({ userName, meetingNumber });
await startMeeting({ userName, zoomAccessToken });
```

Reusing the start config for joining would produce the mirror-image gap, because `{ userName, zoomAccessToken }` lacks the `meetingNumber` that a join requires. The two fields trade places between the methods: the access token is mandatory for starting and optional for joining, and the meeting number is mandatory for joining and optional for starting.